Two weeks is how long a healthcare team should work with Claude Tag (beta) in a single Slack channel before widening the allowlist, meaning the set of channels where it is enabled. That first channel should be an alert or support-engineering channel with GitHub connected, and reviewing the Claude Tag best practices for healthcare organizations comes beforehand. This recommendation is Anthropic's, given on September 14, 2026, in "How healthcare organizations use Claude Tag."